`read:compliance_user_data` is the scope that a Claude Enterprise organization uses to retrieve Claude in Chrome session transcripts from Anthropic's Compliance API. The organization uses this scope with its existing Compliance Access Key, and the API's local session endpoints return the transcripts. Anthropic announced this capability on September 18, 2026, as a beta feature.